**The Claude Security plugin's GitHub Actions job**

The GitHub Actions job of the Claude Security plugin for Claude Code scans a pull request's change, posts a review and suggested fixes, and can block the merge. It can also scan the whole repository on a schedule. Use it only in a repository where you trust everyone who can push. Anyone who adds text or code to a pull request's branch can steer the scan, have it run that code, and make it send model requests on the job's credential. By default, the job fails for a pull request from a fork.